The bedrock-runtime model list for async tools has 13 entries. On Amazon Bedrock (bedrock-runtime), this Messages API feature, which holds a slow tool call open while the conversation goes on, is available for Claude Fable 5.2, Mythos 5.2, Fable 5.1, Mythos 5.1, Fable 5, Opus 5.6, Opus 5.5, Opus 5, Opus 4.8, Sonnet 5.6, Sonnet 5.5, Sonnet 5, and Haiku 5.5. Claude Mythos 5 is not among them. Every listed model must be called through InvokeModel, not Converse, and the feature isn't offered in AWS GovCloud.